Prompts for file-reading commands and for commands the shell parser can't trace can persist in Claude Code auto mode while `permissions.blockReadsOutsideWorkingDirectories` is on (v2.1.257 or later). This occurs over a cloud provider, LLM gateway or proxy, or Claude apps gateway, or without server-side review. For the classifier to take over a recognized file-reading command, both of these must be true: a sandbox enforcing the read block runs the command, and your user settings, managed settings, or `--settings` values set `sandbox.autoAllowBashIfSandboxed` to `true`.